**Q: Am I right that Magnific made Claude Opus its default for enterprise customers in mid-2026? What drove that?**

Yes. In July 2026, Magnific, the AI creative platform, made Claude Opus the default for enterprise users of its main agents. Evidence from both testing and live use supported the move. Claude Opus led on complex creative tasks in Magnific's evaluations, where human evaluators score a fixed set of tasks blind. In production, Opus called tools more reliably and held closer to briefs. The switch itself was a configuration change, because every Magnific team calls models through the company's internal AI gateway. Note the scope: the default applies to enterprise users of the main agents.